Looking for `event.type` directly on the items that a streamed tool runner yields is one level too shallow. In the Claude API TypeScript SDK, those items are the runner's iterations, one per message, and the events live inside each of them. Reaching the events takes a second, nested `for await`. This two-loop pattern, messages outside and events inside, is how to consume the beta `client.beta.messages.toolRunner` when it was created with `stream: true`.

```typescript
// outer: one tool runner iteration (message) at a time
for await (const messageStream of runner) {
  // inner: the stream events of this iteration
  for await (const event of messageStream) {
    console.log(event.type);
  }
}
```